A production manager wants last night's extruder stoppage to show up in the next plant report, and he asks why the whole sequence cannot run unattended from failure to report.

Claude for Manufacturing links these tasks in Chain 4, named "Breakdown to next report." The `breakdown-diagnosis` skill is step 1 of that chain, and it feeds the `daily-production-report` skill by emitting a downtime record.

The chain pauses at step 4 by nature, because that step is a human working a physical machine. Someone has to go to the extruder and do the work. The diagnosis is also advisory throughout, and it remains so until a technician confirms it. The downtime record carries that state explicitly, so the manager's production report cannot present an unconfirmed cause of the stoppage as established.